**Q: For examples in a Claude prompt, I just paste in a list of good outputs, right?**

Outputs are only half of an example. In a prompt for Claude Platform, each example has two parts: a message that Claude might need to answer, and the reply you'd want back.

For a coffee company's app that drafts replies to customer reviews, one example is a review followed by the reply that was posted:

```text
Product: Kenya AA, ground
Rating: 4 out of 5
Review: Great coffee, but it took nine days to get here.

Nine days is too long. Sorry. Glad the Kenya held up.
Sam
```

The review is the message, and the text after the blank line is the desired reply, signed by the company's roaster, Sam.